**A `confirm` refusal yields an error result**

`confirm` can turn down any call in the beta computer toolset of the Claude Python and TypeScript SDKs. It is the callable you pass to your desktop driver to approve or refuse each tool call. A refusal gives that call an error result, and the run carries on afterward. When the refused tool is `type`, the text Claude receives is:

```
The user did not grant permission to run 'type'. Do not retry it unless the user asks you to.
```